A traffic class is a distinct workload within a project's Claude API usage, such as an interactive path or a nightly job. Two classes remain different workloads even when they share one API key. In the `/claude-api cost-optimize` workflow, the cost profile, the ranking of cost levers and every later validation run separately for each class, because "cost per task" means nothing when it is blended across classes.